**Signing with an IAM role instead of a leftover token**

Mei-Ling runs nightly jobs on a cloud machine that has an IAM role attached. She wants the `ant` CLI, the Claude Platform's official command-line tool, to reach Amazon Bedrock with that role, but an old shell profile still exports a token variable.

With Bedrock selected through `ANTHROPIC_BEDROCK_REGION` or `--bedrock-region`, `ant` signs requests with whatever the AWS default credential chain finds. That includes a profile named in `AWS_PROFILE`, keys in the environment and an IAM role. One variable changes this: when `AWS_BEARER_TOKEN_BEDROCK` is set, `ant` stops signing and sends that value as a bearer token. To sign with her role, Mei-Ling clears it:

```sh
unset AWS_BEARER_TOKEN_BEDROCK
export ANTHROPIC_BEDROCK_REGION=us-east-1
ant beta:bedrock:agents list
```